A plant should not spend hours pricing a job it cannot build as specified, and it should not send a customer five questions about a part it is physically unable to make. To avoid both, the check against manufacturing constraints comes first: ahead of the customer questions and ahead of the decision on whether to bid. This sequence is built into `customer-inquiry-intake`, a skill of the Claude for Manufacturing plugin that Anthropic publishes on GitHub in anthropics/claude-plugins-official.